A researcher often starts Claude Code cloud sessions from claude.ai/code and wants them to compact at a size she chooses once, not one she re-enters each time.

She can save an auto-compact window, the fill level of the context window that triggers compaction, to her account. While signed in with a claude.ai subscription, she runs the command with a size in a terminal, VS Code, Desktop app or claude.ai/code session:

```text
/autocompact 500k
```

Claude Code stores the size on her account for the current model. Several conditions apply:

- The command must run outside a project thread.
- The `CLAUDE_CODE_AUTO_COMPACT_WINDOW` environment variable must be unset in that session.
- In the terminal or VS Code, she needs Claude Code v2.1.340 or later, with feature-flag fetching on.

For a different model, she switches to it and saves a size there as well.